**Q: My Anthropic MCP tunnel is running with the sample server, and I'd love to see it work without writing any code. Where do I click in the Claude Console?**

Use Managed Agents. Go to **Managed Agents → Sessions** and start a new session. In the agent picker, choose **Create new agent**, click **+ MCP Server**, and select your tunnel. Two fields follow. **Subdomain** is the route name from the proxy config, which is `echo` for the sample server scaffolded by `/create-docker-mcp-tunnel`. **Path** is `mcp`, because a FastMCP server using the `streamable-http` transport serves at `/mcp`.

The command suggests then asking, "Use the hello tool to greet tunnel." The expected outcome is a tool call followed by its result.